One role sentence and five headed parts make up the layout recommended for every agent system prompt in Anthropic's plugin-dev toolkit for Claude Code plugins. The prompt first tells the agent who it is: "You are [specific role] specializing in [specific domain]." After that come "Your Core Responsibilities", a "[Task Name] Process", "Quality Standards", "Output Format" and "Edge Cases", in that order. The agent-development skill's reference file `system-prompt-design.md` calls this layout the Core Structure.